No prompts arrive at an AI security server while **Enforce verdicts** is off, whatever **Mode** says. A Claude Enterprise Owner or Primary owner who wants Inference hooks to collect the server's allow or deny verdicts without acting on denials therefore changes two things: **Mode**, found under **Failure handling**, is set to **Shadow mode**, and **Enforce verdicts** is then turned on to start the traffic. That combination is shadow mode, and the **Shadow mode — not blocking** badge appears on the settings page for as long as it is active.